**Rule for the pushed authorization request (Claude Platform OAuth, Linked billing beta)**

The pushed authorization request starts the flow in which a customer approves your OAuth app and connects their Claude organization to one of your user profiles. One rule covers its failure: don't redirect the customer's browser. Your app therefore has to look at the result before it sends anyone onward. Linked billing runs on Claude Platform OAuth, a Beta Service whose endpoints, parameters, and behavior can change during the beta.